Suppose an Owner of an Enterprise organization has enabled Claude Cowork for web and mobile, and members on built-in roles can use it there, but members on a custom role cannot. The difference comes from how the org-level setting is scoped: it reaches built-in roles only. What the custom-role members additionally need is the Cowork in the cloud capability, which shares its name with the "Cowork in the cloud" setting that the Owner switched on.